# Review notes on a draft admin announcement about Claude email settings

An Owner of a Claude Enterprise organization drafted a message about **Email updates from Anthropic**, the setting that controls Anthropic's emails to members about new features, tips, and occasional offers. The review below corrects five lines.

> "You'll get an automatic notice once this is switched off."

Remove this. Members are not notified when the setting changes.

> "The change covers all of our company's organizations and every channel."

The scope is narrower. The setting applies to email only and to one organization, so it has to be changed separately in each organization.

> "Anyone who still wants the updates can opt back in, and we can exempt a team."

Both halves are wrong. While the setting is off, members cannot restart these emails on their own, and it can't be turned off for only some members. With the setting on, individuals can unsubscribe at any time through the link in any marketing email.

> "This also ends project-sharing and seat emails."

Product notifications aren't stopped by this setting. Invitations to join the organization, a colleague sharing a project, artifact comments, seat updates, and answers to a member's requests all continue. Questions about turning off some of them go to the support team.

> "It was already off, so an admin must have changed it, and changes aren't tracked."

An organization that asked Anthropic to stop emailing its members before the setting existed may find it already off, and can turn it on or leave it. Each change to the setting is recorded in the organization's audit log and in the Compliance API.